When a Model Context Protocol (MCP) server dropped a tool call before tasks existed, the client could be left waiting, unable to tell if any response or notification was still coming. SEP-1686, created on 2025-10-20, named the cause in its motivation: clients could not explicitly request the status of a tool call. What MCP offered then was progress tracking, in which the host received updates as notifications for calls that carried a progress token.